Approving each action individually, prompt after prompt, is not the only way to supervise Claude Code. A developer can instead settle up front how much Claude may do without sign-off, based on the kind of work being done and on how much trust feels appropriate, and then let Claude proceed within that boundary. The feature that provides this one-time decision is called permission modes.